Anthropic's instrument-data-to-allotrope skill, found in the Bio-Research plugin, lists three native allotropy parsers for chromatography (HPLC, LC) and two for electrophoresis, each with a Vendor enum value. The chromatography entries are Waters Empower (`WATERS_EMPOWER`, .xml), Thermo Fisher Chromeleon (`THERMO_FISHER_CHROMELEON`, .xml) and Agilent ChemStation (`AGILENT_CHEMSTATION`, .csv). The electrophoresis entries are Agilent TapeStation (`AGILENT_TAPESTATION`, .csv) and PerkinElmer LabChip (`PERKIN_ELMER_LABCHIP`, .csv).